To give incident.io's agents an organisation's own knowledge and tools, incident.io uses plugins of skills and connectors (MCP servers, HTTP APIs), which together are called incident.io extensions. Help with setting them up, understanding them and troubleshooting them comes from a skill in the incident.io plugin for Claude that is named `extensions`.